Scoping, proposals, agentic products, security scans, newsletters, market research and pushing code to production are seven kinds of work that one Code w/ Claude 2026 session brings together. The session looks at two businesses in which Claude Code is used across every function, with those seven tasks listed as its range. It is titled "Running every layer of two businesses with Claude Code".